When an MCP result in Claude Code consists of metrics over time, a chart is drawn automatically beneath it in the transcript. Claude also has a chart tool for drawing charts there. These two charting features come from one of the seven mods shipped inside Claude Code, the built-in `easel`, whose code is published in `mods/easel` of the anthropics/claude-code repository.